A museum audio-guide vendor has two theories about Anthropic access events: that reading the signed record directly would reveal them days ahead of the Activity Feed, and that any record entry missing from the feed signals a fault. Neither holds for the Access Transparency transparency log, which is in beta on the Compliance API.

Access Transparency events show up on the Activity Feed within 2 business days of the access. An event is appended to the log only once it is eligible to be served, so the log never reveals it early and polling it is no way around that wait. The log is written first and the feed serves the event afterward. An entry can therefore sit in the log briefly before its event appears on the feed, and the vendor's checker should not report that gap as a discrepancy.